When some customer traffic includes protected health information (PHI), a platform offering Enterprise Frontier Safeguards (EFS) on Claude Platform splits its customers' traffic across two organizations so that PHI stays out of EFS. Traffic with PHI remains in the current organization, where EFS isn't enabled. PHI-free traffic runs in another organization, which is distinct from the internal one and is set to **Customer use**.